Signing in to a Fiverr account may be required at one point when looking for freelancers from a conversation with Claude: submitting a brief through Mira, Fiverr's AI headhunter. Simply talking to Mira is open to everyone, and so are browsing and evaluating talents. These are the access terms stated in the Claude marketplace listing for Fiverr's MCP.